Branches pile up in the repository of a ski-rental kiosk app. The agent commits and pushes its fixes, but a person still opens each pull request by hand. In Claude Managed Agents, a mounted repository provides filesystem and git access only, so pull requests need the GitHub MCP server and its `create_pull_request` tool.

Two entries go on the agent definition, shown here with the Python SDK's beta client. `mcp_servers` says where the server is, and an `mcp_toolset` entry in `tools` refers to it.

```python
agent = client.beta.agents.create(
    name="Kiosk Maintainer",
    model="claude-opus-5-6",
    mcp_servers=[{"type": "url", "name": "github", "url": "https://api.githubcopilot.com/mcp/"}],
    tools=[{"type": "mcp_toolset", "mcp_server_name": "github"}],
)
```

The `mcp_server_name` value, `"github"`, matches the server's `name`. No credential appears here, because the OAuth credential arrives through `vault_ids` when a session is created. If the environment uses `limited` networking, set `allow_mcp_servers: true` or add the server's domain to `allowed_hosts`; otherwise session creation fails with a 400.